No deploy from a brewery inventory tool is getting through its keyless Claude API rule. The engineer entered the first part of the token's subject (the project and environment), while the real subjects continue with a job name.

The field involved is `subject_prefix` on a Workload Identity Federation rule, the rule that decides which identity tokens can be exchanged for an access token. Despite its name, a `subject_prefix` without a trailing `*` must equal the token's whole subject. To match subjects that only start with the value, end it with `*`.

Use `subject_prefix` if your issuer, the service that mints the tokens, always writes the subject in the same format. The prefix should name your organization or project, and the branch or environment. GitHub Actions writes the subject in more than one format, so rules for it can match on `claims` instead.